Before storage is the point at which an organization's AI security server can step in on certain member uploads to claude.ai. For those files, the server either allows or denies the upload. Only some uploaded files are subject to this review, so it should not be treated as covering everything members upload. The capability, announced on December 4, 2026 in beta for Claude Enterprise organizations, is File checks for Inference hooks.